An administrator who wants people to open and edit designs and slide decks in Claude Desktop on 3P (third-party mode) turns on "Allow Artifacts", the boolean key `artifactsEnabled`, which arrived in version 4.16336.0. Making something new takes a second switch on top of it: `artifactsDesignEnabled` for new designs, `artifactsSlidesEnabled` for new decks, or the two together when users need both kinds.